Delete is the user profile operation that the docs don't list for Claude Models on Google Cloud (Anthropic managed). Create, retrieve, list and update are supported on this Anthropic-operated platform. Reaching them takes one of two things: the latest SDK client, or calls sent to the organization-level base URL. Older SDK clients fail on user profile calls here, so check the installed version before building on the feature.